A marketing analyst keeps two browser tabs open. In one she asks a general chatbot for an automation; in the other she pastes its suggestion, gets an error, and goes back to ask again. She wonders why the loop repeats so often.

Many n8n users worked this way before the company built its AI Workflow Builder, according to the Claude customer case study on n8n. They described a task to an external chat-based LLM (large language model), copied the suggested workflow into n8n, hit an error and repeated. It worked, but the external model lacked context about what was happening inside the tool.

The AI Workflow Builder, powered by Claude, moves that conversation inside n8n. It has context about what is happening in the user's workflow, which the case study says makes errors more diagnosable and suggestions more relevant.